`BetaManagedAgentsBedrockSessionRosterEntry` is a type in the Claude Managed Agents beta API for Amazon Bedrock. It represents a session-resolved multiagent roster entry, and its definition points to a single other type:

```
BetaManagedAgentsBedrockSessionRosterEntry = BetaManagedAgentsBedrockSessionThreadAgent
```

Roster entries fill the `agents` array of `BetaManagedAgentsBedrockSessionMultiagentCoordinator`, which holds the full agent definitions a coordinator may spawn as session threads.